The LLM Integration Pattern, an architecture pattern in the Zoom Team Chat skill (`build-zoom-team-chat-app`) of the Zoom plugin for Claude, describes how a Zoom chatbot works with a large language model (LLM). It reads `User Input → Chatbot receives → Call LLM → Send response`. The user supplies input, the chatbot receives it, the model is called, and a response is sent. The skill also indexes a separate LLM Integration example for Claude/GPT.